Four stages, in a fixed order, shape how a change request is put together in Anthropic's Operations plugin: first assess the change, then plan it, then execute it, and finally sustain it. This sequence is the assess-plan-execute-sustain framework, and Claude is told to follow it by the change-request skill, which a user calls with `/change-request` and which lives in the anthropics/knowledge-work-plugins repository.